Batch processing and message streaming answer different needs on Claude Platform. Batch processing takes large volumes of requests and works through them asynchronously, which suits cases where real-time responses are not needed. Streaming, enabled with `"stream": true` on a Messages API request, delivers a single response incrementally as it is produced. The deciding question is whether the application needs its responses in real time. If it does not, and the volume is large, batch processing is the alternative to streaming.